A developer on a parcel-tracking service normally does his Claude Console administration after running `ant auth login --profile admin --admin`. Today he needs to call the organization webhooks endpoints, which take an `org:admin` token scoped to the default workspace or to no workspace.

The `ant` CLI issues a token that isn't scoped to a workspace if he makes two changes to that sign-in. He passes `--scope "org:admin"` in place of `--admin`, and he uses a different profile name, such as `webhooks`, in both the login command and the command that prints the token:

```bash
unset ANTHROPIC_API_KEY

ant auth login --profile webhooks --scope "org:admin"
export ANTHROPIC_AUTH_TOKEN=$(ant auth print-credentials \
  --profile webhooks --access-token)
```

The `unset` line matters because the SDK and the CLI use the key, not the token, while `ANTHROPIC_API_KEY` is set. He needs the admin role and the latest `ant` CLI, and he runs these commands in a shell kept for administration.